**What Claude can do in an external service you connect**

Linking Claude to an outside service lets it reach the data there and possibly change it, according to the permissions you hold. When the link runs through a remote Model Context Protocol (MCP) server that you add yourself, Anthropic has not verified the service, so the server must be one you trust, and Claude's activity with web connectors needs your attention. These cautions apply to Claude's custom connectors.